Editors at a community newsletter must approve each mailing before their agent sends it, and approval can take hours. The developer asks whether that wait costs money on Claude Managed Agents.

Usually it does not. A session waiting for your next message or for a tool confirmation has the status `idle`, and runtime, billed at $0.08 USD per session-hour, accrues only in the `running` status.

Sessions with async tools are the exception. Such a session stays `running` while other work continues, even when one tool call is waiting for your answer. If the newsletter agent has async tools and keeps assembling next week's issue while the send request sits unanswered, that period is billable runtime. A pending approval alone therefore does not show that the meter has stopped. The session's status is what decides it.